**Use custom instructions (Dreaming, Console)**

**Use custom instructions** is a toggle shown when creating a dream for Claude Managed Agents in the Console. Turning it on lets the user enter a steering prompt for the dream, the batch job that reads a memory store and past transcripts and writes a new memory store. The prompt shapes how the dream organizes what it extracts. In the Code with Claude 2026 workshop "Agents that remember," the example prompt is "I am attending CwC, and I want to remember what I've learned."